A warehouse supervisor's reorder script breaks whenever it receives a quantity in the wrong form. The contractor exposing it to Claude as a custom Messages API tool wants inputs checked against the declared schema, and she would also like to attach a sample call.

Setting the optional boolean `strict` to true on a custom `Tool` guarantees schema validation on tool names and inputs. For the sample, the custom `Tool` accepts `input_examples`, an optional array of maps. A third optional field, `cache_control`, takes a `CacheControlEphemeral` object or null and creates a cache control breakpoint. Her definition uses the first two:

```json
{
  "name": "reorder_item",
  "input_schema": {
    "type": "object",
    "properties": {
      "sku": {"type": "string"},
      "quantity": {"type": "number"}
    },
    "required": ["sku", "quantity"]
  },
  "strict": true,
  "input_examples": [{"sku": "PALLET-12", "quantity": 40}]
}
```